A property-maintenance app written without an SDK creates a Claude agent and then opens sessions with it. Its developer set an opt-in header on the creation call only, assuming that once was enough.

Certain Claude beta APIs are tied to particular endpoints, and they need their own value in the `anthropic-beta` header on every request:

| Beta header | Endpoints |
| --- | --- |
| `managed-agents-2026-04-01` | `/v1/agents`, `/v1/sessions`, `/v1/environments` (Claude Managed Agents) |
| `mcp-tunnels-2026-06-22` | `/v1/tunnels` (MCP tunnels) |
| `agent-memory-2026-07-22` | `/v1/memory_stores` and its sub-resources |

Each session call therefore needs `anthropic-beta: managed-agents-2026-04-01` too. If the app adds memory stores on the Claude API, those requests carry `agent-memory-2026-07-22` in place of the agents value, because sending both returns a `400` error. Memory stores on Claude Managed Agents for Amazon Bedrock take `managed-agents-2026-04-01`. The SDK's beta namespace adds these headers automatically.